**Minimum `ant` version for multiagent configuration and `execution_identity`?**

*I need workflows, multiagent config and `execution_identity` for Managed Agents. Which version?*

Use 1.41.0 or later. The Anthropic CLI (`ant`) added these Managed Agents features in two steps. Version 1.40.0 (2026-10-09) added workflows, multiagent configuration and thread status filtering. Version 1.41.0 (2026-10-14) added `execution_identity` on agents. On 1.40.0 you would have the first group but not `execution_identity`.

One later caution applies if you manage agents on Amazon Bedrock with `ant apply`, which version 2.15.0 (2026-12-01) introduced: an agent's `execution_identity` is sent only on create, and `ant apply` refuses a change to it.